**I passed the group ID first to `members.remove`, the same way I did for `members.add`. Isn't that how all the RBAC group member calls work in the TypeScript SDK?**

No, `remove` is the exception. In the Anthropic TypeScript SDK's beta namespace, removing someone from an RBAC (role-based access control) group takes the user ID as its positional argument:

```ts
client.beta.organization.rbacGroups.members.remove(userID, { ...params })
// -> BetaDeletedRBACGroupMember
```

The sibling methods `members.list(rbacGroupID, { ...params })` and `members.add(rbacGroupID, { ...params })` are the ones that start with the group ID. The removal call sends DELETE /v1/organizations/rbac_groups/{rbac_group_id}/members/{user_id}, so the URL names both the group and the user, but the user is what goes first in the method call. The result is a `BetaDeletedRBACGroupMember`.